**Page size when listing a workspace's service accounts**

A request for a workspace's service account members in the Claude API uses a page size of 20 unless the caller asks for another. Any size from 1 through 100 is allowed, so a single page holds at most 100 results. The page size is chosen with the optional `limit` query parameter of List Service Account Workspace Members, as in `GET /v1/organizations/workspaces/{workspace_id}/service_accounts?limit=100`.